Tide tables and harbor conditions for a sailing app are served by a Model Context Protocol (MCP) server that the team already hosts at a public URL. Its developer has been sketching relay machinery to bring Claude to the server and wonders whether an MCP tunnel, the feature that gives Claude a path to a private MCP server, is needed.

It isn't. When an MCP server is reachable from the internet, the right move is to connect to it directly. Three options cover this:

- The Messages API MCP connector, for an app built on the Messages API.
- The Claude Managed Agents MCP connector, for an agent built on Managed Agents.
- A custom connector in claude.ai, for people working there.

MCP tunnels are meant for other cases: a server that can't have a public endpoint, or a network that can't allow inbound traffic from Anthropic's IP addresses.